**Where the cases and the cursor sit in the response body**

A client that reads compliance review cases from the Claude API needs two things from each successful reply: the cases on the current page and a way to reach the following page. The beta endpoint `GET /v1/compliance/review/cases` (List Review Cases) puts both at the top level of one JSON object, which has no other fields. An empty or short list does not prove that the results are finished; only a null cursor marks the final page. The array of cases is `data`, and the cursor, which goes into the next request's `page` parameter with the same filters and sort order, is `next_page`.